The refusal check in the Claude Python SDK branches on `response.stop_reason`. When it equals `"refusal"`, a safety classifier declined the request, and the code prints the explanation or a default message. Otherwise it prints each text block. The branch tolerates both a missing `stop_details` and a null `explanation`.

```python
client = anthropic.Anthropic()

response = client.messages.create(
    model="claude-opus-5-6",
    max_tokens=1024,
    messages=[
        {
            "role": "user",
            "content": "How do I prevent buffer overflows in C?",
        }
    ],
)

if response.stop_reason == "refusal":
    details = response.stop_details
    explanation = details.explanation if details else None
    print(explanation or "This request was declined.")
else:
    for block in response.content:
        if block.type == "text":
            print(block.text)
```